**Briefing: what the Zoom Apps SDK offers an in-client app**

The Zoom Apps SDK (npm package `@zoom/appssdk`) is a set of JavaScript APIs for web apps that run in Zoom's embedded browser. According to the `zoom-apps-sdk` skill in the partner-built Zoom plugin of Anthropic's knowledge-work-plugins repository, it has 100+ methods. The skill's overview sorts the SDK into nine areas, summarized here by purpose.

*Knowing and reacting.* Context APIs supply meeting, user and participant info. Events notify the app about meeting state, participants, sharing and more.

*Acting in the client.* With Meeting Actions, an app can share itself, invite participants and open URLs. Media Controls cover virtual backgrounds, listing cameras and controlling recording. UI Controls handle expanding the app, notifications and popout.

*Authorizing.* The SDK's approach is In-Client OAuth with PKCE, and it works without a browser redirect.

*Rendering video.* The Layers API has two uses. Immersive mode produces custom video layouts, and camera mode produces virtual camera overlays.

*Keeping copies of the app in step.* Two separate features sit here, and they differ in scope. Collaborate Mode shares app state across the participants of a meeting. App Communication passes messages between instances of the app, for example between one in the main client and one in a meeting.

For detail on any area, the skill links to its own reference files, including an API reference organized by category, an events reference listing all event listeners, a Layers API reference and an OAuth reference.